**Automatic redraws and values that survive a module reload**

Claude Code can't tell when a plain variable in a mod's module changes, so a pane built on one needs `$.ui.invalidate('ui.render')` after each change, and the value disappears when the module reloads. For a value that a drawing depends on, there is storage that removes both problems: reading it in a `ui.render` hook subscribes that render site to it, each write triggers a redraw, and a reload leaves it intact. That storage is `$.state`. It is session-scoped, and `/clear`, `/resume`, and `/branch` reset it as well.